Typing a workspace ID into every `ant` command is optional. A Claude Platform personal or service account key that is scoped to the organization does require you to specify the workspace, but the `wrkspc_...` ID can live in the environment, where the CLI finds it automatically under the name `ANTHROPIC_WORKSPACE_ID`. If you would rather state it on the command itself, the flag is `--workspace-id`, as in this request to `claude-opus-5-6`:

```bash
ant messages create --workspace-id wrkspc_01... --model claude-opus-5-6 --max-tokens 1024 --message '{role: user, content: "Hello, Claude"}'
```